**Linking Claude to something besides Google Calendar**

After connecting Google Calendar, a person might want Claude to work with another service as well. The calendar connector deals with meetings, availability and events, so the other service calls for a connector (an integration) of its own. There are two steps: find the connector made for that service, then connect it. The place to search is the Connectors directory in claude.ai, the same catalog where Google Calendar is found.